**Anthropic's preference cookies**

`CH-prefers-color-scheme`, `lastActiveOrg`, `console-sidebar-expanded` and `user-sidebar-visible-on-load` are first-party cookies whose purpose on Anthropic websites is preferences. Each lasts 1 year. `CH-prefers-color-scheme` is set on anthropic.com, claude.ai and console.anthropic.com; `lastActiveOrg` and `console-sidebar-expanded` are set on anthropic.com and claude.ai; `user-sidebar-visible-on-load` is set on claude.ai. All four are necessary cookies and cannot be refused.